A developer runs an interior-design chat on the Claude API. Each conversation starts with the same long catalog, and customers often wander off for several minutes to measure a room. When they return, the next reply costs as much as the first one did, because the 5-minute prompt cache (the stored copy of a repeated prompt prefix) has expired.

A keep-alive request addresses this. Every 4 minutes, the app sends a request on the unchanged prefix with this setting:

```json
"max_tokens": 0
```

The 4 minutes are counted from the start of the previous request, not from its end. Anthropic tested the method on Claude Fable 5.1. In the test cells of August 26, 2026, every keep-alive request that was answered refreshed the cache, and its response reported no output tokens.